No error came back, yet part of the input never reached the model. That was the outcome, under the September 28, 2026 release, when a request to the Claude API included a thinking block that a different, unlinked account had produced. The API dropped such a block first and let the request succeed. The behavior covered thinking blocks from Claude Sonnet 5.5, while those from earlier models were unaffected.